# Questions developers ask before using Claude's async tools

**Can the SDK's tool runner handle async tools for me?**
No. The tool runner in Anthropic's SDKs has no support for async tools. A program that wants them writes its own loop and sends requests to the Claude Messages API directly. Async tools also need a model that supports them, so check Anthropic's list of supported models first.

**What does that loop have to do?**
It has four jobs. It runs slow work in the background. It answers wait calls, which are Claude's calls to the `wait` tool. It sends late results, meaning the final results of calls that were first reported as still running. It also ends every call that it stops.

**Does every tool move to the background?**
No. The loop treats tools according to how long they take. Anthropic's example program has one of each kind. A `run_tests` call goes to the background, because a test run takes minutes. A `list_packages` call is quick and gets its answer right away. Both tools in that program are stand-ins: the slow one sleeps for 10 seconds and returns a fixed summary.

**What must be in place before I build the example?**
You need the latest version of the SDK and a credential that the SDK can find. On your own computer, signing in with the CLI gives you that credential.

**Is there a runtime requirement for C#?**
Yes. The C# version of the program needs .NET 9 or later.

**How long does the example take to build?**
About 15 minutes. The program is assembled from five parts in one file, and nothing runs until the last part is added.